# Design Note: An Inventory Tool for Google Credentials in Claude Tag Bundles

This note plans a tool that adds and reviews `gcp_service_account_key` credentials with the Claude Tag API, a beta open only to Claude Enterprise organizations. This type is one of four that the API can add, update, and delete; the others are `bearer`, `basic`, and `oauth2_jwt_bearer`. The type's name goes in `auth.type`, with its fields alongside.

**Creation.** The tool follows this Python SDK shape, where the Bundle ID comes first:

```python
credential = client.beta.organization.claude_tag.bundles.credentials.create(
    "capp_011CZkZjLP1cWxj5EtMmdgbq",
    display_name="Cloud Storage reports",
    allowed_hosts=["storage.googleapis.com"],
    auth={
        "type": "gcp_service_account_key",
        "key": Path("service-account-key.json").read_text(),
        "scope": "https://www.googleapis.com/auth/devstorage.read_only",
    },
)
print(credential.id)
```

Input validation insists on `key`, the service account's JSON key file as text, and `scope`, a space-separated string of at least one OAuth scope.

**Identity.** Claude acts as the service account unless `subject` gives a Google Workspace user's email address. The form that offers `subject` reminds operators that domain-wide delegation is a prerequisite and that a Google Workspace administrator grants it.

**Secrets.** Responses drop secret fields from `auth`, so the tool can't read `key` back. The inventory shows the non-secret `scope` and `subject` instead.

**Columns.** Each row displays `id` (prefixed `apc_`), `bundle_id`, the Boolean `read_only`, and the RFC 3339 timestamps `created_at`, `updated_at`, and `last_used_at`. The `type` field gets no column because its value is `bundle_credential` for every row; the `auth.type` value is shown instead.

**Usage display.** A `null` in `last_used_at` is the value before a first use. Since the timestamp may lag behind actual activity, the tool labels it as approximate and leaves deletion decisions to an operator.